**In the Claude Tag API there's one error about read-only repositories and another about writable ones. Can I pull the affected repositories out of both with the same parsing code?**

Yes, the two details objects share that field. In the beta Claude Tag organization API, `BetaRepositoryReadOnlyErrorDetails` (error code `repository_read_only`) and `BetaRepositoryWritableErrorDetails` (error code `repository_writable`) each carry `repositories`, an array of strings listing each such entry as sent, in the order sent. The causes differ. `repository_read_only` means an added entry of `repositories` would raise read-only access that the Bundle grants, and the request leaves `read_only_repositories` out. `repository_writable` means an added entry of `read_only_repositories` names a repository that the Bundle grants write access to, and the request leaves `repositories` out.